**Q: What do the two host scripts in the claude-quickstarts docker-memory demo do, and where would I add my own `docker run` options?**

`start.sh` builds the image and then execs the poller, taking the environment ID from `claude-lock.json` and the environment key from `.env`:

```sh
ant beta:worker poll --on-work on-work.sh
```

`on-work.sh` runs on the host once per claimed work item. It reads the item's per-session `secret` from stdin, runs an attached `--rm` container with only that secret, and returns when the container exits. Items that carry no secret are refused. To add flags to the `docker run` call, put them in `SANDBOX_DOCKER_RUN_ARGS`.